Who owns a standalone Claude Design project after an organization runs "Move everything" depends on the original owner's status. A current member whose role has Artifacts remains the owner in Claude. A mistaken removal can be corrected ahead of the move by re-adding the person under the same email. For a project or design system whose owner has left the organization, the new owner is usually the Primary Owner.